**My main Agent SDK session is in plan mode, and I gave a subagent `permissionMode: "acceptEdits"` so it could get on with edits. Why is it still planning?**

The subagent inherited plan mode from the main session. In the Claude Agent SDK, when the main session is in `plan`, `acceptEdits`, `auto`, or `bypassPermissions`, a subagent takes on that mode. So the `permissionMode: "acceptEdits"` value in its `AgentDefinition`, the object that defines the subagent, doesn't take effect under a plan-mode parent.

This is deliberate. Plan mode extends to the subagents you define so that delegating work to one can't be used to skip the review of the plan. A subagent's own mode applies, with some exceptions, only under a main session in `default` or `dontAsk` mode.